Claude Opus 5.5, working in Claude Cowork, can read a large folder of image exports at high resolution. It looks for three kinds of problems in those images: off-brand colors, outdated logos, and missing legal copy. This capability underlies the Cowork example task of auditing a folder of visual assets against your brand guidelines.